**Timeouts when Claude thinks at length**

Timeouts and connection limits can appear on Claude API requests whose thinking runs beyond roughly 32,000 tokens. Some added delay is normal, because thinking lengthens Claude's response time. The figure of 32,000 is approximate and refers to thinking tokens. For a request on that scale, such as a hard problem where Claude is expected to reason for tens of thousands of tokens, use batch processing.